Marta maintains an internal help bot for a logistics firm. She wants staff questions matched to stored articles by meaning, so that Claude can answer from the closest ones.

Vector search fits: it compares embeddings, the numeric representations of text. The Claude Cookbook's MongoDB retrieval-augmented generation (RAG) tutorial from March 2024 defines a Python function, `vector_search(user_query, collection)`. It embeds the query with `get_embedding`, a helper that calls VoyageAI, then runs a MongoDB aggregation pipeline of two stages. `$vectorSearch` finds matches and `$project` formats them.

```python
query_embedding = get_embedding(user_query)
pipeline = [
    {"$vectorSearch": {"index": "vector_index", "queryVector": query_embedding,
                       "path": "embedding", "numCandidates": 150, "limit": 5}},
    {"$project": {"_id": 0, "embedding": 0,
                  "score": {"$meta": "vectorSearchScore"}}},
]
results = collection.aggregate(pipeline)
return list(results)
```

`aggregate` returns a database cursor, so the last line converts it into a list of matching documents that Marta can pass along.